# Worked example: the person who created the Claude Tag API key has left

A Claude Enterprise organization runs Claude Tag, which is Claude working as a teammate in Slack: someone mentions Claude in a channel, and Claude answers in the thread. A nightly Python job configures the channels through the Claude Tag API (beta). The primary owner who created the job's Enterprise Admin API key has just left the company, and Priya inherits the job.

**Does the job still run?** It does. The organization owns an Enterprise Admin API key, not the individual who made it, so the creator's departure doesn't stop it from working. Priya confirms this with a read, using the Python SDK, which sends the `experimental-claude-tag-2026-10-21` beta header for her:

```python
import anthropic

client = anthropic.Anthropic()

workspaces = client.beta.organization.claude_tag.slack_workspaces.list()

for workspace in workspaces:
    print(f"{workspace.id}: {workspace.slack.workspace_id}")
```

The key comes from the `ANTHROPIC_API_KEY` environment variable. Priya leaves it there. She doesn't share it with teammates, and she keeps it out of source control.

**Is the job the only thing that changes settings?** No. People can edit the same Claude Tag settings in claude.ai or in Slack. Whichever change happens last takes effect, and its origin gives it no priority. If the job writes a channel's instructions at 02:00 and a colleague edits them in Slack at 10:00, the colleague's version holds until something changes it again.

**How does she learn the current state?** The Claude Tag API audits settings as well as changing them: it shows which settings apply and where each one comes from. Separately, the changes that the job makes through the API record events in the Activity Feed.